**Why no row shows a tag value**

Two causes explain a Usage and Cost Analytics API report (project tags, beta) in which every row lacks a tag value. Your code may spell the tag key differently from its stored form, so copy the spelling that appears in the rows. Alternatively, the request may not group by any tag, which leaves all rows with `null` (Python `None`, Ruby and Go `nil`, Java `Optional.empty()`) in the `tags` field, called `Tags` in the C# and Go SDKs.